The Claude desktop app was described in Anthropic's webinar "Deploying Claude Cowork across the Enterprise — with PayPal" as giving an organization one deployment that covers the whole org. Within that single deployment, Cowork serves knowledge work and Code serves engineering. The same webinar stated that Claude Cowork is generally available.